Villagers in an indie role-playing game chat with players and check inventory through tools. The studio has always run its model with thinking off so that dialogue starts promptly, and it is now moving to Claude Sonnet 5.5.

On Claude Sonnet 5.5, an integration that runs with thinking off should switch to `between_tools`. It runs the model without up-front thinking and is this model's lowest thinking setting. The request carries:

```json
"thinking": {"type": "between_tools"}
```

Effort, the main control for how much the model thinks, limits where this works. The Claude API accepts `between_tools` at `high` effort or below, and a request pairing it with `xhigh` or `max` returns a 400 error. Responses can still contain `thinking` blocks, because notes written between tool calls come back that way when they exceed a sentence or two. The studio's code should read content by block type.